To see which Rivet version a project runs and what has changed, a developer can read the `@zoom/rivet` entry in `package.json`, browse the TypeDoc modules, classes and type aliases at `zoom.github.io/rivet-javascript`, and watch for updates at https://developers.zoom.us/changelog/. Those three places are what the rivet-sdk skill calls version signals. The skill is part of the Zoom plugin, a partner-built Claude plugin hosted in the GitHub repository anthropics/knowledge-work-plugins.